**Our gateway belongs to another team and I can't change it this week. Is there a setting in Claude Code I can use to get past "Extra inputs are not permitted"?**

There is a fallback. Set this environment variable before you launch Claude Code:

```text
CLAUDE_CODE_DISABLE_EXPERIMENTAL_BETAS=1
```

The other fixes are updating and correcting the gateway. Claude Code v2.1.304 or later retries without `context_management` when that field is rejected, and v2.1.305 or later retries without tool search fields when the message names `defer_loading` or `tool_reference`. If the gateway drops the `anthropic-beta` header, ask its owners to forward it.